**Q: I've run GA4 BigQuery exports for years. If our export numbers disagree with the interface, I assume the BigQuery skill in the Automations.app Claude plugin will adjust the export setup to fix it?**

No, changing the export configuration is outside what it is for. The `ga4-bigquery-reconciliation` skill, part of the Google Analytics Skills – Automations.app plugin in the Claude marketplace, is intended for read-only comparison. It works in two steps. First it plans aggregate queries against the Google Analytics 4 (GA4) BigQuery export. Then it reconciles the export metrics with either the GA4 interface or the Data API. That suits your mismatch as far as comparing the numbers goes, but the skill isn't meant to alter how the export is set up.